A client that lists an organization's set-up Claude Tag Slack workspaces and receives a failure often needs to know which specific error occurred. For the beta List Slack Workspaces method of the Claude API (`GET /v1/organizations/claude_tag/slack_workspaces`), the place to look is the body of the response. A method-specific code such as `compliance_configuration_restricted` is stored under `error`, inside `details`, so the field to read is `error.details.error_code`.